**How Claude sends file bytes to a connector's upload URL**

By default, the bytes of a file that a user uploads through a Claude connector arrive as a `PUT` request. To get a `POST` instead, the server sets `method` to `"POST"` in the upload target it returns. Claude matches each target to a file through `fileId`, which must equal that file's `id`. A server that accepts the upload directly risks its JSON parser handling the body, so it lists the header `Content-Type: application/octet-stream` in the target. These rules come from the experimental MCP File Uploads and Downloads extension, which may change in breaking ways.